# One identity token, two connections

A GitHub Actions workflow that runs the Anthropic Terraform provider against the Claude API handles two kinds of token. The *identity token* is the OIDC token that GitHub Actions issues to the run. The *access token* is the short-lived token that the run receives in exchange, and it acts as a service account in a workspace.

A federation rule governs the exchange. In Terraform, an `anthropic_federation_rule` has a `match` that describes eligible runs, along with `name`, `issuer_id`, `oauth_scope`, `workspace_id` and a target:

```hcl
target = {
  service_account = { service_account_id = anthropic_service_account.ci.id }
}
```

An output publishes the ID of the rule that the workflow authenticates with:

```hcl
output "federation_rule_id" {
  value = anthropic_federation_rule.deploy.id
}
```

The number of exchanges matters. By default, the API accepts a GitHub Actions identity token a single time, yet `terraform apply` connects once to plan and again to apply. If the job is configured through the federation environment variables, the command fails. A federation profile saves the access token, which is what the second connection needs.

The profile is a file that names the rule, the service account, the organization and the file that holds the identity token. When the rule covers all workspaces or several of them, the file's `workspace_id` setting picks the one to use.

Once the service account, issuer and rule exist, the job writes its identity token to the token file and keeps the profile under `configs/` in the configuration directory. It then sets `ANTHROPIC_PROFILE` to the file's name without the extension. For `configs/deploy.json`, the value is `deploy`.